**Q: Zoom web embed: signature error on join, no HD, and my callbacks never fire. Where do I start?**

These are three separate entries in the troubleshooting table of the `zoom-meeting-sdk-web` skill, which belongs to the partner-built Zoom plugin in anthropics/knowledge-work-plugins and covers the Zoom Meeting SDK for Web.

- **Join fails with a signature error:** verify how the signature is generated and check the format of `sdkKey`.
- **No HD video:** enable the SharedArrayBuffer headers and check browser support. SharedArrayBuffer is the browser feature behind 720p/1080p video, and the skill turns it on with the two HTTP headers below.
- **Callbacks not firing:** make sure `inMeetingServiceListener` is called after init succeeds.

```
Cross-Origin-Opener-Policy: same-origin
Cross-Origin-Embedder-Policy: require-corp
```